**I copied `api://AzureADTokenExchange` into my Anthropic federation rule's `audience`, since that's the audience I used on the Azure side. Was that wrong?**

Yes. Workload Identity Federation for the Claude API on Azure Kubernetes Service (AKS) involves two unrelated audiences, one for each hop.

- `api://AzureADTokenExchange` is Microsoft Entra's fixed audience for incoming Kubernetes service account tokens. It belongs on the managed identity's federated credential, as the `--audience` value.
- The client ID of the app registration that represents the Claude API audience (`<APP_ID>`) is the `aud` of the v2.0 token that Entra issues back to your pod.

Anthropic's rule sees only the Entra-issued token, so set its `audience` to `<APP_ID>`. Decode a token from a labeled pod and copy the exact `aud` value to be certain.